Consumed result blocks from web searches and page fetches could be left out of the Claude API response starting on June 11, 2026, an option aimed at agentic workflows. Getting it meant using the newer tool versions, namely `web_search_20260318` for web search and `web_fetch_20260318` for web fetch, neither of which called for a beta header. The parameter those versions added for dropping the blocks was `response_inclusion`.